A technology can be complex, expensive and specialized and still produce data no other method can. That combination earns cryo-EM tomography a LOW rating for how widely it is used and a VERY HIGH rating for how critical it is, when judged by the two axes of the technology development framework. The scoring appears as a practical example in "Skill 3: Optimization Function Selection," found at `references/03-optimization-function.md` under the scientific-problem-selection skill of the bio-research plugin in the anthropics/knowledge-work-plugins repository on GitHub.